**Q: My MCP server supports tasks, and now and then it breaks internally while handling a task method. Is there a special tasks code for that, and does the message text matter?**

The standard JSON-RPC code covers it. Under SEP-2663, the Model Context Protocol Tasks Extension (created 2026-04-27), internal errors are one of the protocol error cases that servers MUST report as a standard JSON-RPC error, and the code is `-32603` (Internal error).

The message does matter: servers SHOULD provide informative error messages that describe the cause of the error. That recommendation covers the extension's other protocol errors too, including `-32602` for a bad `taskId`.

Because SEP-2663 is Final and kept as a historical record, confirm the requirement against the current MCP specification.